A platform engineer who starts Claude Code runners on demand may want a record of why the orchestrator ran the `spawn-runner` hook each time. In a self-hosted environment (public beta, Team and Enterprise plans), every spawn request can bring its cause along, and the hook can write that cause to a log with the session's `CLAUDE_RUNNER_SESSION_UUID`. With Claude Code v2.1.318 or later running on the orchestrator, the cause arrives in the hook's environment as `CLAUDE_RUNNER_SPAWN_REASON`.

```bash
reason="${CLAUDE_RUNNER_SPAWN_REASON:-}"
echo "spawn request for $CLAUDE_RUNNER_SESSION_UUID: $reason" >&2
```